Owen, an engineering manager, was about to tell his team that Claude Code sessions started with `--worktree` could never touch the main project folder. Then a teammate showed him a file that a shell redirect had written there.

Worktree isolation in Claude Code blocks specific tool calls, but it is not a complete barrier. A git worktree is a separate working directory with its own branch, and an isolated session can still reach the main checkout in ways such as these. A command can write files there without git, for example with `cp` or a shell redirect. A command can also run git where Claude Code can't tell from the text where it runs, such as inside a script or with a path worked out during execution.

The user's permissions and sandboxing settings still apply to those commands, so Owen should review those settings rather than rely on isolation alone.